Paolo, a computer science student, watches Claude Code try to save a generated report and fail with `Read-only file system`. He assumes his disk is damaged, yet he can create files normally from his own terminal.

The explanation is Bash sandboxing, the Claude Code feature that runs Claude's shell commands in a sandbox and limits where they can write. With it on, a sandboxed command can fail in two situations: when it writes outside the writable folders, and when it writes to a protected path such as `.git/config`.

Such write failures show errors like these:

- `Read-only file system`
- `Device or resource busy`
- `Operation not permitted`

Paolo can press `Ctrl+O` to open the transcript viewer and read the failed command's error. His next move is to find the path that the command tried to write to, since the fix depends on it.